Two client authentication choices exist for an Okta service app used in Claude API Workload Identity Federation. One is a client secret, suitable only when the workload's environment can keep it securely. The other is keyless in the sense that no shared secret is stored: the workload's public JWK is registered with the app under the **Public key / Private key** option. The second choice is the usual one, and its method name is `private_key_jwt`.